`resources` is the list in the daily-brief quickstart's `deployment.md` (anthropics/claude-quickstarts, on Claude Managed Agents) that attaches memory stores to the deployment. Each entry has three fields: `path`, pointing to the store's YAML file; `access`, which is `read_only` or `read_write`; and `instructions`, text for the agent about the store. The quickstart lists two entries, and the first looks like this:

```yaml
resources:
  - path: ./memory_store_preferences.yaml
    access: read_only
    instructions: The reader's preferences. Re-read them every run. Never write here.
```